**Q: Spent ten minutes looking for a retirement date and ended up reading about Claude model versioning. Aren't versioning and deprecation the same topic?**

Claude Platform gives them separate pages, because they answer different questions.

- **"Model IDs and versioning"** (https://platform.claude.com/docs/en/about-claude/models/model-ids-and-versions) explains how model IDs, aliases, and pinned snapshots work.
- **"Model deprecations"** (https://platform.claude.com/docs/en/about-claude/model-deprecations) gives the lifecycle status and retirement commitments for every Claude model.

For a retirement commitment you want the second one. Using Claude Sonnet 5 as the example, a question about how an ID like `claude-sonnet-5` works belongs to the versioning page. Whether that model is still active, and how long Anthropic commits to keeping it, belongs to the deprecations page.